**Where a thread's tool permission policy appears**

The permission policy for an agent's tools is visible in the example reply to List Session Threads (`GET /v1/sessions/{session_id}/threads`, Claude API, Managed Agents beta). It is nested in a `default_config` whose value is `{"enabled": true, "permission_policy": {"type": "always_ask"}}`. A `configs` array sits alongside that default. Both fields belong to one entry of the `tools` array in the thread's `agent` object, and that entry's type is `agent_toolset_20260401`.